**Q: I assumed every MCP client speaks the newest protocol. Why won't my Kotlin client connect to a server that only takes 2026-07-28?**

Not every client is on the newest version. The Kotlin client from the Model Context Protocol (MCP) "Build an MCP client" tutorial uses protocol version 2025-11-25, because that is what the latest stable release of the MCP Kotlin SDK supports. Whether a connection works depends on what the server accepts. A server that accepts 2025-11-25 will connect to this client. A server that accepts only 2026-07-28 will not. When a Kotlin MCP client fails against a particular server, find out which protocol versions that server accepts, and pair the client with one that accepts 2025-11-25.